**Q: My monitoring code assumes `anthropic-ratelimit-requests-remaining` is on every Claude Tag API response. Safe assumption?**

Not quite. That header, along with `anthropic-ratelimit-requests-limit` and `anthropic-ratelimit-requests-reset`, appears once the request has been checked against its budget (reads or changes). From that point all three are present regardless of status code, and they describe the budget that was checked.

Requests rejected earlier carry none of the three. Examples include:

* The key, scope, or headers are wrong.
* The organization doesn't have the API, so every request returns `404`.
* The organization isn't enabled for changes, or has a restricted compliance configuration, and receives an access error.

Make the headers optional in your parser. The Claude Tag API is in beta for Claude Enterprise organizations.